Someone on a 3D-printing support team has a theory: if the harness has trimmed an early message in a Claude Opus 5.5 chat, escalating to Claude Fable 5.2 gives the conversation a clean slate. The first escalation returns a 400.

Moving up does not clear an earlier edit. In preserved thinking on the Claude API, a model that reads another model's `thinking` block also runs the prefix check on it, testing whether the conversation before the block is unchanged. Claude Fable 5.2 reads Claude Opus 5.5's blocks, so it judges those minted before the trim and finds the history altered.

Claude Fable 5.2 enforces this check on every account, so the edited history is a 400 unless the request sets `prefix_mismatch_behavior` to `"drop_block"`, which drops the blocks as `prefix_binding_mismatch`. The switch itself is not an edit; an append-only history keeps the reasoning.